**Three itinovo CRM skills compared: rates, confirmations and templates**

The itinovo CRM plugin in the Claude marketplace gives travel agencies, tour operators and DMCs (destination management companies) a way to operate itinovo, their CRM, through conversation with Claude. Three of its skills bring information about travel services into itinovo, and the plugin's listing gives each a different starting point and a different result.

*load-supplier-price-list* starts from a supplier's price list or contract. That material can be a PDF, a spreadsheet or a web page the user has opened. What ends up in itinovo is the supplier itself, carrying rates broken down by season, room, board and occupancy.

*confirm-with-suppliers* concerns trips that have already been sold. It asks suppliers to confirm the services in those trips and chases any answers that have not come back. When a supplier does confirm, the skill records the details: the code, the price, the option, the cancellation terms and the payment dates.

*offer-to-template* works from something the agency has already sold, such as a quote in Word or PDF or an old programme, or from the programme of a tour operator the agency works with. Its output is a reusable itinovo template laid out day by day with its services.

| Skill | Input | Result in itinovo |
|---|---|---|
| load-supplier-price-list | Price list or contract | Supplier with rates |
| confirm-with-suppliers | Services of sold trips | Recorded confirmations |
| offer-to-template | Past offer or operator's programme | Day-by-day template |